**Two Claude Code sessions visible at once in the desktop app. How?**

The Code tab in Claude Desktop offers two ways, both starting from the session list in the sidebar.

- **Side by side (split view)**: hold **Option** on macOS or **Alt** on Windows and click the session. You can also right-click it and select **Open in**, then **Split view**.
- **Separate window**: hold **Cmd** on macOS or **Ctrl** on Windows and click the session. The right-click route is **Open in**, then **New window**.

The modifier key decides the result: Option or Alt puts the second session next to your current one, while Cmd or Ctrl gives it a window of its own.